Claude Opus 5.5 is the model Anthropic recommended, in an article dated November 12, 2026, as the "daily driver" for knowledge work. By that term Anthropic means the model a person leaves selected when working with Claude on research, analysis, and writing or producing memos, reports, spreadsheets, and decks. Anthropic said that people and teams who use Sonnet for daily work and hold Opus back for heavy analysis or complex projects should reconsider. Its reasoning was that a more capable model can complete a task with less work, and this can offset much of its higher price per token.